**Q: Our team has been holding off on Claude Tag in Slack because it's a beta. Any word on when that ends, and which plans get it?**

The beta has already ended. The Claude Code 2.1.345 release notes, dated December 10, 2026, changed Claude Tag in Slack from beta to generally available. The plans named in that announcement were Team and Enterprise. If your organization is on either of those and the beta label was the reason for waiting, that reason no longer applies. Check which plan you have first, because the general availability was stated for Team and Enterprise only.